A developer has finished tuning a Claude-based meeting-notes product. He chose a model, then a prompt, then an effort level, and each round showed a saving. For his report he is about to combine the three per-round results into one figure.

That figure would be too high. Three sequential selections, each made on the data that chose it, overstate the combined win. In an eval-driven cost-reduction search on Claude, the headline comes from the final joint confirm, a pre-registered run of the full (model, prompt, effort) configuration.

He re-samples effort around the chosen point at n>=3, on held-out cases if any exist. The run reports against the same three adoption gates, registered before it fires: score within the quality band, cost lower beyond the registered margin, and the predicted mechanism visible in the measurements. The confirm's number goes in the report as the headline.